Reporting Claude's thinking next to its output for a Messages API call takes two lookups on the response's usage data. The output figure is `response.usage.output_tokens`. The thinking figure lies one level deeper, and Anthropic's example for comparing effort levels treats thinking as 0 if the details object turns out to be empty. In the Python SDK:

```python
client = anthropic.Anthropic()

response = client.messages.create(
    model="claude-opus-5-6",
    max_tokens=16000,
    output_config={"effort": "high"},
    messages=[{"role": "user", "content": "Outline a deploy checklist."}],
)
details = response.usage.output_tokens_details
thinking = details.thinking_tokens if details else 0
print(response.usage.output_tokens, thinking)
```

The full path to that deeper value is `response.usage.output_tokens_details.thinking_tokens`.